A pull request to a Model Context Protocol (MCP) SDK or tool can be closed simply because no issue was assigned for it. Some repositories apply that rule, and rules differ from one repository to the next. To avoid the closure, a contributor finds out whether assignment is required and requests it if so. The answer is in the repository's contributing guide, or, when none exists, comes from asking in its channel, such as `#python-sdk-dev`.